Git history and the context window both expose any secret written into an Agent Skill. An author who pastes a token into a bundled script creates that exposure, and the same goes for an API key or password in any Skill file. Secure credential stores or environment variables should hold these values, leaving Skill content free of them. Enterprise reviewers call this risk hardcoded credentials and rate it High concern.